A project tracker's connector creates a fresh account whenever someone comes back from Claude's approval page, which gives existing customers duplicates.

Signing in with Claude (beta) has an ordered procedure for the connector's authorization server at that moment:

1. Find Claude's saved authorization request by the server's own `state`, and check the callback's `iss`.
2. Exchange the code and validate the ID token.
3. Look for the person's account by `sub`, the identifier that the OAuth app gives the person, and then by email address. A matching address can need a login first.
4. When no account exists, present the product's privacy policy and its own terms before creating one.

The lookup in step 3 comes before any account creation, so the tracker checks for an existing customer first.